A Python chat loop that resends its history on every turn can let the Claude Messages API track where the cache should end. Nothing has to be marked on individual blocks:

```python
client = anthropic.Anthropic()

response = client.messages.create(
    model="claude-opus-5-6",
    max_tokens=1024,
    cache_control={"type": "ephemeral"},
    system="You help plan vegetable gardens.",
    messages=[
        {"role": "user", "content": "My plot gets morning sun."},
        {"role": "assistant", "content": "Leafy greens suit that well."},
        {"role": "user", "content": "Which ones first?"},
    ],
)
```

Content through the final cacheable block is cached, the breakpoint advances on subsequent turns, and matching prefixes are read from cache. Passing `cache_control={"type": "ephemeral"}` at the top level like this in the Anthropic Python SDK is automatic caching.